Scoping, a timeline check and a full log read all come before any root cause is named in one fictional continuous integration (CI) investigation. Scoping compares 6 hours of failure rate by pipeline with the previous day, using `sum(ci.test.failures) by (pipeline)`. The timeline check covers the releases feed and the last 2 hours of merges to `ci/` paths. One complete failure log is read rather than only its summary. Root cause and fix follow, and the incident is resolved when metrics return to baseline. This sequence appears in INC-2031, a made-up test-fixture thread in the On-Call Kit repository, anthropics/oncall-kit.